# Worked Example: Onboarding an Owner Who Struggles With Customer Follow-Up

Suppose an owner using Anthropic's Small Business plugin starts the `smb-onboard` skill with no connectors active and names customer follow-up as the main headache. The skill's checklist leads Claude through the case as follows.

The connector priority matrix, which maps a headache to tool categories, puts CRM first and mail second. The prove-value recipe, meaning the first real run, is `lead-triage`, the growth quick-win that ranks who to call back first.

Claude asks what the owner uses as a CRM, then takes one of three paths in order, stating it once with a one-line trade-off. When the plugin has that connector, Claude guides the connection. When it does not, Claude offers `build-connector`, which checks the connector directory and otherwise connects through Zapier, and says what this unlocks and how much setup time it takes. Should the owner refuse Zapier or have no CRM, the recipe's zero-connector path (CSV, pasted text) is run and Claude moves on to mail, naming only the category when describing what would deepen the result.

Assume the CRM connects. The checklist says to run the recipe as soon as this first connector is live, so `lead-triage` does not wait for mail. Had connectors been active at session start, the matched recipe would have run ahead of the interview.

Now assume the CRM's leads carry no company record. An optional third category, lead data and enrichment, can fill in company size and industry. Since it is metered in credits per row, it is never the first ask, and the checklist names no vendor for it. If the owner already has one, it is connected after the CRM and `lead-triage` uses it; otherwise the recipe runs without it.